**Q: If one row in my BigQuery streaming insert is bad, the request behaves like a transaction and I can treat it as all-or-nothing, correct?**

No. The streaming insert endpoint, `insertAll`, is not transactional, as the bigquery-api skill's reference in Anthropic's `claude-tag-plugins` repository states. It returns `insertErrors` on a per-row basis, so check that field to find out which rows had problems. The endpoint, with `{p}`, `{d}` and `{t}` for project, dataset and table, and a sample body look like this:

```
POST /projects/{p}/datasets/{d}/tables/{t}/insertAll
```

```json
{"rows":[{"insertId":"dedupe-key","json":{"col":"val"}}]}
```

Each entry in `rows` carries its column values in `json` and can carry an `insertId`, a per-row key that gives best-effort deduplication.